# Questions and answers: Claude Code auto mode across a company

*What does auto mode do?*
It lets a classifier evaluate each action a Claude Code agent wants to run, so that the user does not approve every command. The answers below draw on Anthropic's August 7, 2026 account of Garner Health, Nuro and Gusto.

*How widely has a company deployed Claude Code?*
Garner Health, a healthcare technology company, gave it to all 550 employees across every function in February. The tool is wired into core systems including Salesforce, Zendesk and Snowflake. Employees are encouraged to spend about two hours a week automating the most repeatable parts of their job.

*What did auto mode change at Garner Health?*
Platform engineering manager Evan Magnussen and most of his colleagues use it in every session. He said, "We've built out a standardized software development lifecycle for the entire engineering organization that is really only possible because of auto mode." Earlier, by his description, permission management meant tediously hand-curating approved command lists and watching piped commands get rejected.

*Is the classifier the only control?*
At Nuro and Gusto it is one of several. Nuro engineers put outright denials for the most dangerous commands, like recursive deletes, in their settings, and the company leans heavily on skills. The classifier's judgment calls happen within those limits.

*How does Gusto restrict what agents can reach?*
Gusto uses a defense-in-depth setup, in which several controls are layered. Its MCP traffic passes through a governed proxy layer with tool guards and prompt inspection, so agents have tightly scoped permissions before auto mode ever weighs in.